**Writing one runbook for a polyglot team**

Q: We use several languages, and I'd love a single "set up credentials" step in our runbook for EFS bucket automation. Does one variable cover them all?

A: Yes. For customer-owned storage requests under Enterprise Frontier Safeguards (EFS, in beta), the `ant` CLI and the Anthropic SDKs for Python, TypeScript, C#, Go, Java, PHP, Ruby, and Rust all take the `org:admin` access token from `ANTHROPIC_AUTH_TOKEN`. The condition is that `ANTHROPIC_API_KEY` is unset, because the API key is sent when both exist. Your shared step can be:

```bash
export ANTHROPIC_AUTH_TOKEN="<org:admin access token>"
unset ANTHROPIC_API_KEY
```

Two notes belong beside it. The token's account must have the admin role, and the token is short-lived, so a 401 error from the Admin API calls for a new one.